# Decision guide: a Claude Code plugin's MCP server won't start

A Claude Code plugin can bundle an MCP server. When that server fails to start, the wording of the message tells you what to change and who should change it.

**The Errors tab in `/plugin` shows `Invalid MCP server config for "<server>": <error>`.** Choose by the error that follows the server name.

| Error text | Where the fault is | Action |
|---|---|---|
| `Missing environment variables: <names>` | Your shell | Set those variables in the shell you launch Claude Code from, then begin a new session |
| `URL is unset or invalid` | A `${user_config.*}` option used in the URL has no value | Run `/plugin configure <plugin>` |
| `has an invalid MCP url` | The plugin's own configuration | Correct the `url` in the plugin's MCP configuration |
| `headersHelper for MCP server '<server>' references ${user_config.*}` | The plugin's own configuration | Correct the `headersHelper` in the plugin's MCP configuration |

For the last two rows, report the problem to the plugin's author when the plugin is not yours.

**You see `Bundled MCP server "<name>" was not started: it needs configuration`.** Here the plugin ships the server as an MCPB bundle that declares `user_config`. Either a required setting has no saved value yet, or a saved value fails the bundle's own validation. Claude Code skips that one server, and the rest of the plugin works. Versions before v2.1.285 skipped it without printing this line.

If the plugin came from a marketplace, select it on the **Installed** tab of `/plugin`, choose **Configure**, and enter the values. Saving closes `/plugin`, Claude Code reloads plugins, and the server starts once that reload applies.